"Create a one-page PDF from this brief" is one request a new user might give Claude to try out a design plugin. Two more are "Make three Meta ad concepts in our brand" and "Turn this sales call into a follow-up deck." These three sample prompts come from the Claude marketplace listing for the plugin named Moda - Slides and Designs.